A government affairs attorney once learned about a proposed rule a week after the public response window had shut. She now wants a running view of which windows are open and a record of whether her company chose to respond. The regulatory-legal plugin in Anthropic's claude-for-legal repository covers this with one skill:

```
/regulatory-legal:comments
```

It tracks comment periods for NPRMs, the proposed rules that agencies open for comment. It shows three things: what is open, the comment deadlines, and a decision log on whether to file. During setup, the plugin's interview asks whether she wants proposed rules from her watchlist flagged for a filing decision. If she says yes, comment tracking is enabled and a default owner for comment decisions is recorded in the config.